A veterinary clinic's scheduling agent can ask for open appointment slots through a function that runs in the clinic's own backend. The developer needs to know when the agent wants that function, which arguments it chose, and whether to go ahead.

Claude Managed Agents calls such a function a custom tool, and reports each invocation as an `agent.custom_tool_use` event on the session's stream. `event.name` identifies the tool and `event.input` holds the arguments. In the Anthropic TypeScript SDK, inside the loop over `client.beta.sessions.events.stream(session.id)` (a beta-namespace call):

```typescript
case "agent.custom_tool_use":
  console.log(`\nCustom tool call: ${event.name}`);
  console.log(`Input: ${JSON.stringify(event.input)}`);
  break;
```

Receiving the event is not itself a signal to execute. The `evaluated_permission` field decides whether the client runs the tool. With `"allow"`, the backend runs it and sends a `user.custom_tool_result`. With `"ask"`, it first sends a `user.tool_confirmation` and runs the tool only if the call was approved.